**Claude Code printed something about "retrying without streaming," yet my answer still arrived. What happened?**

You saw this warning: `Streaming response ended before any complete data was received. Retrying without streaming.` Your model provider's streaming response, the kind that delivers output in pieces as it is generated, finished without handing Claude Code any usable data. Claude Code then sent the same request again in non-streaming form so that the turn could complete, which is why you still got a reply.

The warning is shown only once per session, and only in interactive sessions, so later occurrences in the same session won't print it again. Versions before v2.1.239 made the same non-streaming retry but displayed nothing about it.